### Does a failed cheap setting stay failed?

*Early in our migration a cheaper Claude setup flunked the eval, so I crossed it off. Since then we've rewritten the legacy prompt. Still crossed off?*

That verdict expired when the prompt changed. The setup was one cell of a model × effort grid (one model paired with one effort level), and it was judged under the old prompt. Cleanup can make a previously failing cheaper cell viable. A cost-reduction search therefore retests one neighbor "down-left" of the incumbent, which is your current passing configuration. You have two candidates to choose from: the same model at one effort notch lower, or the model one tier lower at the effort level that just passed. Test only one of them.